**Device-bound sign-ins in Trusted Devices for Claude Code Remote Control**

Remote Control lets claude.ai/code or the Claude mobile app steer a Claude Code session running on your own machine. Trusted Devices is an optional safeguard for it, available on Pro, Max, Ultra, Team, and Enterprise plans and off by default. With the setting on, interacting with a Remote Control session normally takes an enrolled device and a sign-in no more than 18 hours old.

Device Bound Session Credentials (DBSC) can loosen both checks. Some browsers, Chrome among them, use DBSC to tie a sign-in to a key stored on the computer. If claude.ai accepts that key for Trusted Devices, the member might see no prompt to sign in or enroll for as long as the browser keeps proving it holds the key.

The 18-hour limit is affected first. A member with an accepted device-bound sign-in can keep working beyond 18 hours without confirming presence. The key does not show who is using the computer, so it says nothing about the person at the keyboard.

Enrollment changes too. The browser can enroll in the background for that sign-in, and a browser enrolled this way might be missing from the member's **Trusted devices** list and might trigger no enrollment email. To end its access, the member logs it out from the **Where you're logged in** list in account settings at claude.ai/settings/account.

Separately, Trusted Devices credentials expire on their own when they are not renewed. A device that goes unused therefore drops off the trusted list automatically, without the member removing it.